**Can I stop Claude Code from reloading my client certificate whenever a connection drops?**

Yes. Set this variable before launching Claude Code:

```bash
export CLAUDE_CODE_DISABLE_MTLS_RELOAD_ON_STALE_CONNECTION=1
```

Since v2.1.232, Claude Code responds to a connection-level error on an API request, such as a connection reset or TLS handshake error, by re-reading the mutual TLS (mTLS) certificate and key files and retrying. The variable turns off that re-read only. Claude Code still reads the files at startup and whenever it applies settings, so with the reload disabled, rotated files take effect at the next settings application or the next startup, and no earlier.